**Decision guide: getting public reviews into the review-reputation skill**

The review-reputation skill in Anthropic's Small Business plugin accepts public reviews by three routes. The questions below show which route applies and what Claude is told to do in each case.

**Can the owner download an export?** This is the route the skill prefers. It says that Google Business Profile and Yelp both allow the owner to download their reviews. Each exported review comes with its rating, date, reviewer name and full text, and the export includes reviews that pagination hides on the public page. Claude is instructed to request one on the skill's first run; by the skill's estimate, the download takes the owner two minutes and improves every later run.

**Is there no export?** The fallback is to fetch the business's public review pages and read what renders. Those pages truncate, paginate and reorder, so the result is incomplete. Claude is told to say so in the report's Sources section, the part that lists what was pulled, and not to present a partial pull as a complete one.

**Has the owner pasted reviews into the chat?** Pasted text is also accepted. Claude tags those reviews `[Review]` and uses them.

**Do the reviews come from more than one site?** In that case the skill forbids totaling a rating average across them. Its reasoning is that Google's average and Yelp's average are different numbers about different populations, and that an owner who repeats a blended figure to a customer will be wrong.